Six weeks into working with an AI agent, a school's admissions office keeps hitting the same snags, and when a second agent joins, it knows nothing of what the staff already learned. Claude Academy recommends that human-agent teams use a weekly retro, a look back at how the work went, to improve their process. At the end of every week, both the agents and the humans share what's working and what requires adjustment. The team then asks its agents to save these observations so that other agents can use them later. For the admissions office, that could be a Friday session where staff and agents each report, followed by a request that the agents save what was said.